**Q: I'm zipping a plugin straight from my Git checkout on a Mac to upload to Claude for Government. Do I have to clean out every hidden file by hand?**

Only some of them. Claude for Government drops `.gitignore`, `.DS_Store` and Apple's `__MACOSX/` folders for you. Repository files such as `.github/` or `.gitattributes` are different: you must leave those out yourself.

The underlying rule is that nothing in a plugin package may start with a dot, with two exceptions. One is `.claude-plugin/`, the folder that holds the manifest, and the other is a `.mcp.json` file at the root. While you are checking the contents, look at the names as well, since all file and folder names in the package must be ASCII.